**How do I log out of the Claude for Government web portal, and will it always ask for my password the next time?**

Use the **Sign out** button in the footer. Every page of the Claude for Government Account portal, the area with your own account details, shows your email address and that button at the bottom. Selecting it ends the session you are currently using. Being asked for credentials afterward is not guaranteed: whether your next sign-in requests them depends on your agency's single sign-on setup. To end a session in some other browser or Claude application, open the **Sessions** tab and select **Sign out** on that session's row.